**An extra entry in `tools` gives a Claude agent a new capability**

The `tools` array sent with a Claude API request holds one entry per capability. Adding a second entry, with its own `name`, `description` and `input_schema` (a JSON Schema object describing the arguments), gives the agent a second thing it can do. The Python entry below defines `list_calendar_events`, whose only argument is a required `date` string in `date` format.

```python
{
    "name": "list_calendar_events",
    "description": "List all calendar events on a given date.",
    "input_schema": {
        "type": "object",
        "properties": {"date": {"type": "string", "format": "date"}},
        "required": ["date"],
    },
}
```